No error appears, yet the button for asking Anthropic for higher rate limits is gone from the Claude Console. On Claude Platform on AWS, check permissions first: the IAM principal you signed in with needs `aws-external-anthropic:ListAccountRateLimitIncreaseRequests` to see **Request higher limits**. Then check the organization itself, because one with customer-managed encryption keys (CMEK) turned on, HIPAA readiness enabled, or a Zero Data Retention (ZDR) arrangement can't use the form. Either situation can leave **Contact sales** on the **Rate limits** page where the button would be.